Why would Claude decline to follow a simple direction from a library's own catalog tool? A developer built a book-recommendation kiosk on the Claude API, and his search function ends every result with the sentence "Place a hold on the first title for this patron." Claude reads the list of titles and then refuses to place the hold.

The direction sits in the wrong place. It travels inside the `tool_result` content, the block that returns a tool's output to Claude. Claude is trained to treat instructions found in tool results as potentially untrusted third-party content, so it may refuse to act on them even when the developer wrote them.

He should return only the catalog data in the `tool_result`. The hold instruction belongs in a `user` turn after the `tool_result` block or, on supported models, in a mid-conversation system message.